Late in the week an analyst refreshes a chart with new figures, and nobody rereads the summary a few slides earlier that describes it. The ib-check-deck skill from the Pitch Agent plugin in Anthropic's anthropics/financial-services repository says this is where decks go wrong quietly: someone edits the chart on slide 7 and forgets the narrative on slide 4. Its data-narrative alignment step has Claude map each claim to the data that is supposed to support it. For a trend statement such as "declining margins", the question is whether the chart actually goes in that direction. For a market position claim such as "#1 player", the question is whether the revenue and share data support it.